**Report format of `/analyze-fx-carry`**

The `/analyze-fx-carry` command in the LSEG Financial Analytics Plugin tells Claude how to order its final report. It opens with the carry-to-vol ratio, defined as annualized carry divided by ATM (at-the-money) implied volatility, and an overall assessment of attractive, moderate or unattractive. Detailed supporting data comes afterward in tables. That data covers spot and forward pricing, the carry term structure, a vol surface snapshot and historical context.